A librarian about to try Claude in Chrome for the first time asks where she should begin, and whether hidden instructions on websites are a solved problem. They are not, by Anthropic's own account. Prompt injection, where attackers hide instructions in web content to redirect Claude, is what Anthropic calls "a moving target." The company says it keeps hunting for new attacks and builds what it learns into each model it releases. Its recommendation for new users of Claude in Chrome is to start on sites they trust, and it points to its safety guide for more best practices. The librarian would do well to begin with her library's own catalogue before sending Claude to unfamiliar sites.